**Why an SSH session can stay signed in longer than the organization's session length**

Up to 30 days is the limit for both sign-ins that a Claude Desktop SSH session can run on with a Claude account, but only one of them follows the organization's session length. When Desktop signs Claude Code in on the remote machine, a shorter organization session length caps that sign-in. The other one keeps its limit of up to 30 days whatever the organization sets. It is the separate sign-in of Claude Desktop's **Code** tab.